A usage panel built on the TypeScript Agent SDK shouldn't reorder or relabel the plan's usage meters, because the server owns their selection, scope, labels, severity and order. The meters arrive in the `limits` field under `rate_limits` in `SDKUsageReport`, the experimental `/usage` report type exported from v0.3.273, and they are meant to be displayed exactly as received. The panel also needs to tell two cases apart:

```typescript
function describe(report: SDKUsageReport): string {
  const limits = report.rate_limits?.limits ?? null;
  if (limits === null) return "Claude Code has no rows to report";
  if (limits.length === 0) return "The server reported no meters";
  return `${limits.length} meters`;
}
```